**Who sends the follow-up after a tool call, me or Anthropic?** *I pictured the Claude Messages API holding my request open while the weather lookup happens, then finishing the reply.*

Your code sends it. A Messages API call takes a conversation as input and gives back Claude's next message. When that next message is a tool call, the call is over. Getting from a question to an answer through one tool call therefore takes a pair of requests: the first returns the tool call, and the second, which includes the tool's result, returns the answer. Your program assembles request two out of what response one contained. For a question such as "What should I pack for Lands End today?", plan on two exchanges with the API.